**Q: My Managed Agent saves notes to its memory store, but I'd like a say in what it keeps and how it lays things out. Am I right that the `prompt` on the memory resource is the place for that?**

Yes. The optional `prompt` field of a Claude Managed Agents memory store resource is injected into the system prompt, where it steers how the agent uses the store: when to read, what to write and how to organize it. Anthropic's "Agents that remember" workshop calls it "the lever you'll iterate on." The workshop's own value is "Track which CwC sessions I have attended, resource links I mention, and anything I flag to follow up on." It suggests changing that text, rerunning the write and recall sessions, and checking whether the store's file structure changes.